The anthropics/skills repository on GitHub collects skills that demonstrate what is possible with Claude's skills system. Its contents span creative applications (art, music, design), technical tasks (testing web apps, MCP server generation) and enterprise workflows (communications, branding and others). Every skill is self-contained: it has a folder of its own, and inside that folder a `SKILL.md` file carries the instructions and metadata that Claude uses.